Migrating logins from a spreadsheet is tedious, so a veterinary supply company's developer scripted it: one `basic` credential per row, added to a Claude Tag Bundle. Most rows went through. A handful came back with `400` and no error code, and each of those had an empty cell in the login-name column.

For a `basic` credential in the Claude Tag API, which is in beta and available to Claude Enterprise organizations only, `username` must be 1–512 bytes. An empty string falls below the minimum, and anything past 512 bytes is above the maximum. `password` is limited to 8,192 bytes. A request outside either limit returns `400` with no error code, and a refused add stores nothing.

The developer fills in the missing names, adds a check on both fields that measures bytes rather than characters, and resends only the failed rows.